**`events/subscribe` and `events/list` for no-expiry subscriptions**

`events/subscribe` and `events/list` remain useful after a webhook subscription is granted no expiry, and the MCP Events Extension proposal (SEP-3415, 2026-10-05) says clients SHOULD still call them occasionally. The `events/subscribe` response advances the cursor (the client's resume position) during quiet periods, surfaces delivery problems in `deliveryStatus`, and is where suspended delivery reactivates. A periodic `events/list`, which returns the server's event types, bounds how long a descriptor change can go unnoticed. Correctness no longer depends on either call.